One secret, pasted into every cluster's configuration: that is the shortcut a small team uses for its construction-site scheduling tool, whose MCP server project managers reach from claude.ai. The tool is served by one MCP tunnel in Claude Enterprise, with the tunnel stack installed on two clusters, and both hold the same connect token.

The recommended arrangement is one connect token per install, where an install is the tunnel stack on a single cluster or host. With separate tokens, revoking one keeps the other installs connected. On Helm, each cluster keeps its token in a Secret such as `tunnel-connect`, whose name changes when the token is replaced.

Sharing also complicates retirement. If a departing install shares its connect token with another install, the token can't be revoked with the departing one. The team has to keep it through the removal and then replace it on the install that stays.